**Can the citations in a Claude answer be cached for the next call?**

Not directly. A developer who asks Claude several questions about one equipment manual through the Claude API might hope to cache the citation blocks returned with each answer, but those generated blocks are not directly cacheable. What can be cached is the manual itself, the document those citations point into. To optimize performance, the developer marks the top-level `document` content block with `cache_control`, the field that applies prompt caching, and leaves citations enabled on that same block.